**We have a latency target for a Claude API feature. Surely "met it" is self-explanatory once the numbers arrive?**

Define it beforehand instead. In a measured latency search, where many changes are compared on an eval across several passes (a pass runs a set of configurations over the same tasks), the meaning of "meets the target" is written down in advance. It sits inside the first decision rule, the one that fixes the wait and the percentile. One example definition: the point estimate is under the target in every pass. That wording is an example, and you can choose another, provided it is in the report file before the first comparison. This part of the rule applies only where a target exists.